"How long can we keep calling this model?" is a question about a retirement commitment, and "Is this model a legacy one?" is a question about lifecycle status. A team lead who approves a year of work on `claude-fable-5-1` through the Claude API may want both answers first. Claude Platform gives both for Claude Fable 5.1, and for any other Claude model, on the page named "Model deprecations": https://platform.claude.com/docs/en/about-claude/model-deprecations.